**How does my tool tell Claude that it failed when I use the TypeScript SDK?**

I define tools with `betaZodTool` in the Anthropic TypeScript SDK. When the input is bad, what should `run` do so the model hears about it?

**Answer:** Throw a `ToolError` from `run`, the function that executes the tool. The SDK then reports the failure back to the model. The class is imported from `@anthropic-ai/sdk/resources/beta/messages`, while `betaZodTool` comes from the beta Zod helpers. Here `isValidUrl` stands for your own check:

```typescript
import { betaZodTool } from "@anthropic-ai/sdk/helpers/beta/zod";
import { ToolError } from "@anthropic-ai/sdk/resources/beta/messages";
import { z } from "zod";

const checkTool = betaZodTool({
  name: "check_url",
  inputSchema: z.object({ url: z.string() }),
  description: "Check that a URL is valid",
  run: (input) => {
    if (!isValidUrl(input.url)) {
      throw new ToolError(`Invalid URL: ${input.url}`);
    }
    return "The URL is valid";
  }
});
```